**Claude's authorization request across entry points**

Claude's request, the authorization request that Claude sends to a developer's authorization server during connector sign-up, doesn't vary with where the person started. Every place that displays the **Continue with Claude** dialog box produces the same request. A developer who builds sign-up with Claude from a connector, which is in beta, therefore writes one implementation, and it covers all of those places.